**Can I send `"headers": null` to clear all headers on a Claude API telemetry destination?**

You can't. On the update endpoint, `POST /v1/organizations/telemetry_destinations/{destination_id}`, the `headers` field itself can't be `null`, and neither can `state` or `workspaces`. What accepts `null` is an individual value inside `headers`, which removes that one header from the OpenTelemetry destination:

```json
{ "headers": { "x-old-header": null } }
```

The complete list of things that take `null` in this request is `display_name`, `traces`, `traces.endpoint_url`, `traces.content_mode`, `traces.max_content_bytes`, and individual `headers` values. To leave any other field alone, omit it from the body.